Pausing before 10% of turns pushed a Claude Sonnet 5 triage session to $0.99 USD under one prompt cache duration and left it at $0.71 USD under the other. Without pauses the order reversed, $0.60 against $0.70 USD. At 5% paused the costs were $0.69 and $0.70 USD, a near tie caused by that draw's pauses falling on small prefixes. Anthropic measured this on August 23, 2026, with cache reads at $0.20 USD per million tokens. In each pair the first figure is the 5-minute setting and the second is the 1-hour setting.